**I'm new to this. What does a graph-grounded answer from Claude look like compared with a normal one?**

The Claude Cookbook knowledge graph guide asked `claude-sonnet-5-5`, "Which locations are connected to people who were part of Apollo 11, and how?" Without the graph, the model listed many birthplaces, schools and mission sites from pretraining, such as Wapakoneta, Purdue University and Tranquility Base.

Given the graph's edges, it named the Moon as the only location directly linked to the crew, citing `(Buzz Aldrin) --[walked on]--> (Moon)` and the matching Neil Armstrong edge. It listed indirect chains separately, such as reaching Kennedy Space Center through the Apollo program. It also flagged gaps: Armstrong had no explicit "part of" edge, and Michael Collins had no edge directly to a location.